A credential limited to billing a single customer, for at most 1 hour, comes out of each successful code exchange in Linked billing, the beta Claude Platform OAuth feature. It arrives in the response as `access_token`. Don't confuse it with your operator service account's access token, since this one is the customer's own. Both it and the `refresh_token`, which is returned when you asked for `offline_access`, go into secret storage.